**Smallest possible example, please: two turns of history, I want the second left untouched. What goes to the Claude Messages API?**

Only the first turn. In keep-tail compaction (beta, header `compact-2026-09-04`), the API summarizes whatever it receives, so `messages` holds the first `user` message and its `assistant` reply, alongside a `compaction` object of type `summarize`:

```json
{
  "model": "claude-opus-5-6",
  "max_tokens": 16000,
  "messages": [
    {
      "role": "user",
      "content": "I am building a recipe app. Help me name the main entities in the data model."
    },
    {
      "role": "assistant",
      "content": "Start with Recipe, Ingredient, and Step. Add a RecipeIngredient entry that holds the quantity and unit for each ingredient in a recipe."
    }
  ],
  "compaction": { "type": "summarize" }
}
```

The second turn appears nowhere in this body. You hold it back and send it unchanged after the returned block in the next request.